Late in a hackathon, a student compiling her first Zoom client on Windows sees four errors, all pointing into Zoom's own header files:

```
Error C2061: syntax error: identifier 'uint32_t'
Error C3646: 'GetAudioJoinType': unknown override specifier
Error C2059: syntax error: ')'
Error C2238: unexpected token(s) preceding ';'
```

The Windows build-errors guide in the partner-built Zoom plugin for Claude (repository anthropics/knowledge-work-plugins) lists exactly this set. According to the guide, the Zoom Windows SDK headers use the integer type `uint32_t` but do not include `<cstdint>`, the standard header where it is defined. The errors appear in two SDK headers: `rawdata/rawdata_renderer_interface.h` at lines 57 and 65, and `meeting_service_components/meeting_participants_ctrl_interface.h` at line 139. She can check the file names and line numbers in her build log against these. The guide's remedy is to add `#include <cstdint>` to her own files, right after `<windows.h>` and ahead of the SDK headers.